Each time a puzzle-game studio reviews its eval, a designer copies Claude's replies out of the transcript and pastes the markup into a scratch file to see the level-preview snippet. The snippets arrive as fenced code blocks in the reply text.

The claude-api skill's full eval report viewer (`build-report.mjs`, part of the `/claude-api build-eval` workflow) removes that chore. When an assistant turn's `content` contains a fenced block marked `html`, `svg` or `json`, the viewer adds a "> Render" toggle to it automatically, with no extra work in the runner.

Two conditions apply. The toggle is suppressed on any turn that already has attachments, because the attachment slot is then the single source for that turn's artifact. It also exists only in the full viewer, which is usually absent from the extracted skill; the lite report inlines no transcripts and links trace files instead.